**Glossary: workspace terms that matter when a user profile must go**

**User profile.** A Claude Platform record for one end customer, with an ID beginning `uprof_`.

**Attached user profile.** The user profile tied to a workspace. The attachment can't be changed, so an existing workspace can't be reassigned to another profile. Files and other data don't move between workspaces either. An end customer who stays and gets a replacement profile therefore needs a new workspace for the new profile, with their requests moved there before the old workspace is archived and the old profile is deleted.

**`user_profile_id`.** The workspace field that holds the attached profile's ID. To learn which workspaces block a delete, list the workspaces through the Admin API, read every page, and match this field against the ID. On Claude Platform on AWS, repeat the listing in each AWS account and region in use. An archived workspace goes on showing the ID here after the profile is deleted, and the value can't be cleared.

**Admin API.** The API used to list and archive workspaces in this procedure. It needs admin access. The Claude Console offers another way to archive a workspace.

**Archive.** A one-way operation that stops all requests through a workspace. Every workspace that has a profile attached must be archived before that profile can be deleted; until then the delete returns a `400`.

**Files and message batch results.** Data stored in a workspace. Archiving doesn't delete it, but afterward it can be neither downloaded nor deleted. Copy out whatever is still needed, and delete whatever has to be erased, while the workspace is still active.